**I thought a Claude Tag channel rule forces its environment on every matching channel. One of ours matches the pattern and still runs elsewhere.**

A channel rule, which covers Slack channels by name pattern, doesn't always win. A channel's own **Environment** setting takes priority over any rule. For a public code channel, meaning a Slack channel dedicated to one piece of work, the setting of the channel it was started from also takes priority.

A rule likewise doesn't replace an environment set on the workspace or on the **Slack** page when that environment is limited to some members or has been deleted. Start with **Environment** under **Sessions** on the channel page's **Advanced** tab. Slack Connect channels and channels running with channel-only access because of a guest skip the rule's environment as well.